`mcp__docs`, added to the `deny` permission rules in Claude Code, blocks both the skills and the tools of the MCP (Model Context Protocol) server named `docs`.

```text
mcp__docs
```

It reaches further than the deny rule `Skill(mcp__docs__*)`, which targets the server's skills. One thing stays open: normal resource reads from the `docs` server are still allowed with `mcp__docs` denied. In the terminal, the rule is added by running `/permissions`.